The `tool_response` field of `PostToolBatchToolCall` in the TypeScript Agent SDK holds the serialized `tool_result` content for one tool call. `PostToolBatchToolCall` is the element type of `tool_calls`, the array given to a `PostToolBatch` hook after a batch of calls resolves. The same field name exists on `PostToolUseHookInput`, but there it holds a structured `Output` object, so the two shapes differ even though both are typed `unknown`.

```typescript
type PostToolBatchToolCall = {
  tool_name: string;
  tool_input: unknown;
  tool_use_id: string;
  tool_response?: unknown; // serialized tool_result content
};
```